A graduate student in urban planning wants Claude to read a dozen city council pages, but every pasted page arrives cluttered with menus, footers and sidebar links that bury the actual text. Lyrenth, a plugin listed in the Claude marketplace, is built for this job. It reads any web page as what it calls an AIDocument, a clean and token-efficient version of the page. Give it a public URL and it returns Markdown together with the page's title, description and structure, with the navigation and boilerplate removed. Tokens are the units of text a model reads, so a stripped page takes up less of them than the raw one. The student can add the plugin with the "Add to Claude" link on its marketplace listing. The condition to remember is that the URL must be public.